A developer building a math homework helper wants a short script showing what happens to earlier reasoning when instructions change mid-chat. The Claude API's prefix check invalidates thinking blocks whose preceding content changed, and a beta reports each one in `input_transformations`. This Python SDK loop on `claude-opus-5-6` adds a system prompt on the last turn only:

```python
import anthropic

client = anthropic.Anthropic()
user_turns = [
    "How many positive integers below 500 have exactly 6 positive divisors?",
    "How many have exactly 8?",
    "How many have exactly 10?",
]

messages = []
for turn, user_turn in enumerate(user_turns, start=1):
    messages.append({"role": "user", "content": user_turn})
    response = client.beta.messages.create(
        model="claude-opus-5-6",
        max_tokens=16000,
        thinking={
            "type": "adaptive",
            "block_binding": {"prefix_mismatch_behavior": "drop_block"},
        },
        system="Answer briefly." if turn == len(user_turns) else anthropic.omit,
        messages=messages,
        betas=["thinking-binding-controls-2026-08-01"],
    )
    messages.append({"role": "assistant", "content": response.content})
    for entry in response.input_transformations or []:
        if entry.type == "thinking_dropped":
            print(entry.type, entry.path, entry.reason)
```

Passing `anthropic.omit` leaves `system` out of the first two requests. Appending all of `response.content` keeps the thinking blocks in the history. The `"drop_block"` value discards invalid blocks instead of raising an error, and each printed line gives a dropped block's location and reason.